# Decision guide: runtime checks in an anthropic-sdk-python review

REVIEW.md, the code review instructions of the anthropics/anthropic-sdk-python repository, settles runtime checks as follows.

**Does the change copy validation that the API does?** Report it as Important. The same holds for code that validates, reorders, defaults or drops part of a request the caller built, and for code that fails on an enum member, union variant or field this version does not know.

**Does it add a runtime check of an API response (a model's tool input included), or a runtime type check of input the caller's types cover?** Report it where the code could go on without it. A clearer error for a value that would fail anyway is no justification, nor is being more idiomatic or robust. Four cases are exempt:

- a null check on an optional value
- a value that decides a security or permission question
- a tool runner parsing a model's tool input into the tool's declared type
- reading into an error body that may not be an object, where the read would otherwise throw (the fields read still pass through as-is)

**Does it keep an `isinstance`, `None` or `callable` check for a case the type rules out?** Report it where the diff widens the annotation, or adds a `reportUnnecessaryIsInstance` or `reportUnnecessaryComparison` suppression, to keep it, unless a wrong value would be a security problem.

**Is a response check, type check or client-side validation missing?** Neither report nor suggest one, except for a security or permission value or the error-body read above. What an application can do to its own process, credentials or telemetry also goes unreported.